GetRoomRows, GetRooms, PollPromise and QueryRepository are the four tools provided by the Ivo plugin for Claude. The plugin, listed in the Claude marketplace, connects Claude to Ivo so that users can explore contracts, ask questions with supporting evidence and build renewal calendars, and these four names make up the tool list on its listing.